Kwame, who tracks engineering costs at a media company, sees charges for Claude's pull request reviews on a repository where an admin had switched them off. A Claude Approvals policy can explain this. With a repository's **Code review** switch off, or with the switch under **Review** off in **Organization settings > Claude Ship** on claude.ai, such a policy can start billed reviews. Neither Code Review switch prevents that. There are two ways to stop these reviews: change the policy, or turn off Approvals. Code Review's spend limit applies to the reviews a policy starts, as Kwame can note in his cost report. His next step is to check whether the repository has an Approvals policy file.